**Worked Example: Reviewing a Draft Efficacy Assessments Section**

A protocol writer has drafted Section 8.1, Efficacy Assessments, for a hypothetical Phase 2 drug trial that uses imaging, laboratory tests and a daily diary and that permits rescue medication. The writer checks the draft against FDA-Clinical-Protocol-Template.md, the template in the clinical-trial-protocol skill of the anthropics/healthcare GitHub repository.

The first check is against the template's list of procedure types, which apply only as relevant to the trial. The imaging falls under radiographic or other imaging assessments, and the tests under biological specimen collection and laboratory evaluations. The diary is the template's own example of questionnaires or other instruments for patient-reported outcomes. Three categories remain to consider: physical examination, procedures completed as part of regular standard of clinical care, and special assays or procedures. The last covers items such as immunology assays, pharmacokinetic studies, flow cytometry, microarray and DNA sequencing.

Next, the writer notices that the draft is silent on what participants will learn. The template asks for a discussion of the results of study-specific procedures that will be provided to participants, giving imaging and laboratory evaluations as examples, so a paragraph is added.

Since this trial permits rescue medication, the draft must also address when endpoints are assessed relative to its dosing.

The final check concerns a conditional instruction. If an individual's medical chart, or diagnostic results from regular medical care, will be used for screening or trial data collection, then Health Insurance Portability and Accountability Act (HIPAA) rules, other relevant federal or state laws and local institutional requirements should be followed as applicable. In that case, Section 8.1 should also note which information is obtained through review of existing data.